Claude Design can build a prototype with a product's real components, meaning the same buttons and forms that the product already uses. When it has them, the prototype matches what engineers will build. When it does not, Claude draws its own version of each component, and that version only looks similar to the real one.